# Decision guide: how to start a Claude Managed Agents run

A session is one run of a hosted agent in Claude Managed Agents, and the kickoff is what sets it working. Two questions settle which mechanism to use.

**Does the job run on a schedule?** If it does, skip per-session kickoff. Create a deployment by calling `deployments.create()` with `schedule` and `initial_events`. Every time the deployment fires, it creates the session autonomously.

**Otherwise, does the job produce one deliverable?** If it yields one checkable thing, send `user.define_outcome` with a rubric. This is the default. A rubric is a set of explicit criteria that can each be graded, and the harness keeps iterating and grading until the rubric passes.

When there is no single artifact, send `user.message`. It suits three situations: conversational sessions, agents that field a stream of questions or requests, and runs whose effect is to change records in an outside system, such as tickets.

| Job | How it starts |
|---|---|
| Build a CSV with a numeric `price` column per SKU | `user.define_outcome` plus rubric |
| Chat with a person who steers the work | `user.message` |
| Answer incoming questions one after another | `user.message` |
| Update tickets in a tracker | `user.message` |
| Run every night with nobody starting it | `deployments.create()` |

The two events are alternatives. Pick `user.define_outcome` or `user.message` as the kickoff for a session, and never use both. An agent that answers many questions does not get an outcome for each answer, so it stays on the conversational kickoff.